**Q: I treated `cache_creation` in the Claude usage report as a number and my sum broke. How do I get total cache creation tokens?**

`cache_creation` is an object, not a count. In results from the Admin API's `usage_report/messages` endpoint, it splits cache creation tokens across two fields, `ephemeral_1h_input_tokens` and `ephemeral_5m_input_tokens`. The total is the sum of the two, and reading only one can undercount. In Python, where `result` is one entry from a time bucket's `results` list:

```python
cache_creation = result.get("cache_creation", {})
cache_creation_tokens = (
    cache_creation.get("ephemeral_1h_input_tokens", 0)
    + cache_creation.get("ephemeral_5m_input_tokens", 0)
)
```

The `{}` and `0` defaults keep the sum working when a key is absent. Cache reads are shaped differently: they are a plain top-level field on the result, `cache_read_input_tokens`.